Capping what Claude Tag spends in Slack is an Owner's job, whether the cap is the spend limit for the whole organization or a limit on a single channel. The Owner can also review a breakdown of spend for each channel in the same place. All of this sits on the Usage page, reached through Organization settings › Usage.